**Which EFS bucket breakages do I fix by hand with gcloud rather than with another apply?**

Two of them, for a Cloud Storage bucket used as customer-owned storage with Enterprise Frontier Safeguards (EFS, in beta).

**A deleted custom role.** Run `gcloud iam roles undelete` within 7 days. An apply doesn't restore the role.

**A disabled key version.** Run `gcloud kms keys versions enable`. If the version is scheduled for destruction, run `restore` first and then `enable`.

Act well before the 7-day limit. While the bucket isn't working, Anthropic retries failed writes, and you can lose that data unless you restore the bucket within about 46 hours of the request.